Deepak started a refactoring task with Claude Code in the cloud before lunch. Now he wants to carry on with that same session in the terminal on his laptop. His plan was to copy pieces of the conversation across by hand, because the repository is on his company's self-hosted GitHub and he doubts a handoff works there.

The feature he needs is teleport sessions, and Claude Code supports it with GitHub Enterprise Server (GHES). The `--teleport` flag moves sessions between the cloud and the terminal:

```bash
claude --teleport
```

GHES support is available for Team and Enterprise plans, and it depends on an Owner of the Claude organization having connected the GHES instance once. With that connection in place, Deepak can run cloud sessions on the repository and use `--teleport` to move them.